**Q: Searching for something like an `anthropic_` resource that makes an IAM role or a project for Claude Managed Agents on Bedrock. What's it called?**

You won't find one. For Claude Managed Agents on Amazon Bedrock, the Anthropic Terraform provider creates neither IAM roles nor Amazon Bedrock projects, so both have to be set up outside this provider.

What the provider does with a project is refer to it. The `workspace_id` argument in a `platform = "bedrock"` block takes `default` or an ID starting with `proj_`, and naming a project there doesn't bring it into being. The provider also doesn't check that the project exists. If it's missing, a run that reads or deletes a resource stops with `Cannot tell whether the resource exists`.